Every week, someone in the marketing department asked Dana the same thing: which mode of Claude should they open for the job in front of them? Dana trains staff on internal tools, and she wanted a way to stop teaching that decision at all.

Unified Claude removes it. It is Anthropic's one experience for chat and Cowork, generally available for Claude Enterprise organizations. With Unified Claude turned on, members don't pick chat or Cowork before starting a task. The choice is unnecessary because every conversation begins as a chat, and Claude continues in an Anthropic-managed cloud sandbox when the task needs code or files. This holds only when the feature is on. New Enterprise organizations have it on by default, and in an existing organization an Owner or Primary Owner can turn it on in Organization settings > Capabilities.